`can_use_tool` is the tool permission callback of the Python Agent SDK, and it replaces the interactive permission prompt. The SDK calls it when the permission evaluation flow resolves to a prompt. It is therefore not a check on every tool call. Two kinds of call run without it: a call that an `allowed_tools` entry or a settings allow rule approves, and a call that the permission mode approves, such as a file edit in `acceptEdits` mode.